A platform engineer at a logistics company routes all model traffic through a shared gateway that sorts requests by business unit. He wants every request from the dispatch team's desktops to carry a label saying which tenant it belongs to.

In Claude Desktop on 3P (Claude Desktop in third-party mode, configured by the organization), the managed-configuration key `inferenceCustomHeaders` does this. The app calls it "Custom inference headers", and it has existed since version 1.8089.0. Its value is an object mapping header names to values, and those headers go out with every model request. His value, with a header name his gateway defines:

```json
{"X-Tenant": "dispatch"}
```

He was also tempted to add the gateway's secret there. That is the wrong place: the key is for routing and tenant headers only, because it is stored and distributed as plain configuration. Credentials must stay out of it.